An airport-lounge operator runs concierge kiosks from several vendors, each streaming answers from the Claude API in a different language. The lead engineer wants one line per vendor saying what to catch when an answer fails midway.

Once a stream has started, the API sends failures as error events, and each SDK delivers all of them as one type:

- Go: `*anthropic.Error`
- Rust: `StreamError::Event`
- Java: `SseException`
- C#: `AnthropicSseException`
- PHP: `APIStatusException`
- TypeScript: `APIError`
- Python: `APIStatusError`

Because the type is the same for every event, it doesn't tell what went wrong, and the status doesn't either: it is the stream's 200 or is absent. Vendors check `error.type` for a value such as `overloaded_error`, or read the error code if the event has one. A connection that drops mid-stream sends no error event. Each vendor should use the latest SDK version.